**Why the agent's behavior changed with no release**

Diego administers a workspace shared by several teams. One morning a scheduling assistant starts following different instructions, yet the release log shows nothing. A colleague experimenting in a notebook had changed the prompt an hour earlier.

This follows from how Claude Managed Agents works. There is no built-in approval workflow on `agents.update` (`client.beta.agents.update` in the Python SDK), and any API key in the workspace can call it. Each call creates a new version of the agent. Callers that pass the bare agent ID, as in `agent=AGENT_ID`, get the latest version, so they start using the new prompt on their very next session.

Diego's fix is to have production callers pin a version on `client.beta.sessions.create`:

```python
agent={"type": "agent", "id": AGENT_ID, "version": 1}
```

New versions then receive no production traffic until someone changes that number.